A logistics firm has desktop agents written in Java and Go that operate a freight quoting program. Both were built on an earlier version of Claude's computer use tool and carry an opt-in flag on every request. The engineer moving them to the `computer_toolset_20260801` toolset wonders whether the flag needs a newer date.

The toolset is sent with no beta header, so the flag is removed. In raw HTTP, drop whichever line the integration sends:

```
anthropic-beta: computer-use-2025-11-24
anthropic-beta: computer-use-2025-01-24
```

With an SDK, remove the `betas` option. In Java that means deleting the `.addBeta()` call, in Go and C# the `Betas` field, and in Rust `.add_beta()`. The request should also leave the beta namespace: call the Messages API through the standard client. This step goes together with the other migration changes, such as setting the `tools` entry's `type` to `computer_toolset_20260801`.